**From Imagine with Claude to visuals that change with the conversation**

The visual feature that Anthropic brought to Claude's chat conversations in March 2026 began as a preview called Imagine with Claude. Anthropic showed that preview in the fall of 2025 and presented it as a way for Claude to build visuals in real time, with no code involved. The chat feature, released in beta, is a version of it.

What the feature produces is custom work: charts, diagrams and other visualizations placed in-line in Claude's replies. These creations are not fixed at the moment they appear. As the conversation develops, Claude can tweak and modify them. The user can steer this process too, since once a visual exists, they may ask Claude to adjust it or to dig deeper.

This ongoing revision fits the purpose that Anthropic assigns to the visuals. Claude builds them to help users understand whatever topic is under discussion at the time. Anthropic contrasts them with artifacts, an existing part of Claude's conversations. Artifacts are permanent tools and documents that Claude creates, and they are meant to be shared or downloaded as more polished work. An artifact is therefore a product to keep, while an in-line visual is an aid to the explanation in progress.